The Blaze SQL plugin, which lets Claude query a database or data warehouse, provides twelve tools according to its Claude marketplace listing. In alphabetical order they are `describe_tables`, `execute_sql`, `graph_sql_result`, `list_dashboards`, `list_saved_queries`, `list_schemas`, `list_tables`, `read_dashboard`, `read_saved_query`, `search_dashboards`, `search_saved_queries` and `suggest_schema_context_update`. The listing gives each of these tools by name.